A nightly job that lists stored files and sends each one to Claude can hit failures on IDs that the list just returned. In the Claude Files API, an expired file stays in list responses, and `GET /v1/files/{file_id}` still serves its metadata, for as long as 30 days. Any Messages request pointing at it nonetheless fails before inference. The fix is a filter: skip each file whose expiration timestamp is earlier than the current time. That timestamp is the `expires_at` field.